Python's `re.search` is the way to debug the regex variant of the Claude API's tool search tool when Claude fails to find an expected tool. The cause of such a miss is a pattern that matches none of the searched fields: the tool's name, description, argument names or argument descriptions. Test the pattern like this:

```python
import re; re.search(r"your_pattern", "tool_name", re.IGNORECASE)
```

Because tool search matches case-insensitively, differences in capitalization can be ruled out.